**The `limit` query parameter**

`limit` sets the maximum number of memory stores returned per page by List Memory Stores (Amazon Bedrock), a beta Claude API endpoint. It is an optional number in int32 format. When it is left out, the default of 20 applies, and the highest value it allows is 100. This request asks for up to 50 stores on one page:

```
GET /anthropic/v1/memory_stores?limit=50
```